The checklist for Friday's version bump at a laundromat chain has one line: upgrade the stack that connects Claude to the machine-status tools. The chain pulls images from its own registry, and it once built custom images that hold its forward proxy's certificate authority (CA).

Two image tasks come before any upgrade of a Claude Enterprise MCP tunnel stack. A team with a private registry copies the new release's images there first. A team that built images for a forward proxy also builds them again on the new release and pins the resulting digests. The rebuild is needed because an upgrade keeps whatever digests you pinned earlier. It repeats only the five steps for adding the forward proxy's CA to the images. The chain is in both groups, so both tasks go above the upgrade line.